It is round two for a library research assistant on the Claude API, and the app still calls its journal-lookup tool too rarely. The developer has been treating the system prompt as the only thing worth editing and is drafting another version of the same instruction.

Eval hill-climbing (change the app, rerun the eval, compare) allows a round to be spent finding out where the headroom lies, especially early on. The analyzer subagent that proposes changes may suggest a different lever entirely instead of one more wording of the same sentence. Two such levers are a tool description and an API parameter.

For this app, the analyzer might propose rewriting the description of the journal-lookup tool, provided that it is within the agreed scope and not on the off-limits list. The round then shows whether that lever moves the score.